Midway through a session, a tabletop game-master bot freezes. Its `roll_dice` function multiplied a string because the dice count arrived as `"2"`. On another night, `apply_damage` failed because the target field was absent. The bot runs on `claude-sonnet-5-6` with ordinary tool definitions.

Both are known risks of calling tools without strict mode. Claude might return incompatible types, such as `"2"` instead of `2`, or omit required fields, and either one can break a function and cause a runtime error. Reliable agentic systems require guaranteed schema conformance.

Strict tool use on the Claude API supplies that conformance. The developer sets `"strict": true` on `roll_dice` and `apply_damage`. From then on, whenever the stop reason is `tool_use`, the `input` of each call strictly follows the tool's `input_schema`, including its types and required fields. A response that stops with `schema_enforcement_failed`, which is rare, should be discarded and its calls not run.